By default, developers choose how they log in to Claude Code. To narrow that choice, a settings file can specify claude.ai sign-in with `"claudeai"`, Claude Console sign-in with `"console"`, or a cloud gateway in place of a first-party login with `"gateway"`. The gateway value counts only when it comes from a source that Claude Code also reads for the gateway URL key, `forceLoginGatewayUrl`. User, project, local and managed files all accept the key, which is `forceLoginMethod`:

```json
{
  "forceLoginMethod": "claudeai"
}
```